**Data events and Management events: reading CloudTrail for Claude Platform on AWS**

Each API route on Claude Platform on AWS has two fixed properties: the IAM action that authorizes it, in the `aws-external-anthropic` namespace, and the AWS CloudTrail event type it is logged as, either Data or Management. The HTTP method does not predict the event type. Creating an environment is a Data event, while merely listing vaults is a Management event.

Among Claude Managed Agents resources, environments and memory stores are logged entirely as Data events. Vaults, including their credential routes, and webhooks are logged entirely as Management events.

Environments, memory stores and vaults share one six-route pattern:

| Request | `/v1/environments` (Data) | `/v1/memory_stores` (Data) | `/v1/vaults` (Management) |
| --- | --- | --- | --- |
| `POST` on the collection | `CreateEnvironment` | `CreateMemoryStore` | `CreateVault` |
| `GET` on the collection | `ListEnvironments` | `ListMemoryStores` | `ListVaults` |
| `GET /{id}` | `GetEnvironment` | `GetMemoryStore` | `GetVault` |
| `POST /{id}` | `UpdateEnvironment` | `UpdateMemoryStore` | `UpdateVault` |
| `POST /{id}/archive` | `ArchiveEnvironment` | `ArchiveMemoryStore` | `ArchiveVault` |
| `DELETE /{id}` | `DeleteEnvironment` | `DeleteMemoryStore` | `DeleteVault` |

Webhooks differ slightly. Under `/v1/webhooks`, the collection takes `GET` (`ListWebhooks`) and `POST` (`CreateWebhook`), and `/v1/webhooks/{id}` takes `GET` (`GetWebhook`), `POST` (`UpdateWebhook`) and `DELETE` (`DeleteWebhook`). The sixth route, `POST /v1/webhooks/{id}/regenerate_signing_secret`, has its own action, `RotateWebhookSecret`.

The path prefix is not a reliable guide either. Workspace routes under `/v1/organizations/` are Management events, yet the Usage and Cost Analytics API, which shares that prefix, produces Data events. Its routes are `GET /v1/organizations/analytics/usage`, authorized by `ListAccountUsage`, and `GET /v1/organizations/analytics/cost`, authorized by `ListAccountCost`.